Oyelaran is writing a server that suggests the next line while a screenwriter types, so delay matters more to him than anything else. He rated speed as 10 and cost as 3, assuming a ten-point scale.

In the Model Context Protocol (MCP), the numbers in `ModelPreferences`, which a server sends with a `sampling/createMessage` request, use 0 for a factor that is not important and 1 for the most important factor in selecting a model. `costPriority` covers cost, `speedPriority` covers sampling speed (latency), and `intelligencePriority` covers intelligence and capabilities. His intent translates to:

```json
{
  "costPriority": 0.3,
  "speedPriority": 1,
  "intelligencePriority": 0.5
}
```

The client MAY ignore these values, since the preferences are advisory. Protocol version 2026-07-28 deprecates `ModelPreferences` (SEP-2577), which stays in the specification for at least twelve months.